# Toolsets in the Claude Messages API: the browser family

Most entries in the `tools` array of a Claude Messages API request (`POST /v1/messages`) describe one tool and give it a `name`. The browser toolset works differently. It is a single entry with no `name`, and it declares a whole family of browser operations, called members. The entry is identified by its type:

```json
{ "type": "browser_toolset_20260801" }
```

Two optional fields can accompany `type`: `cache_control` and `configs`.

The `configs` object is sparse, which means that it lists only the members whose settings should differ from their defaults. Each key is a member name, and each value holds that member's overrides. A member that has no key keeps its defaults. Three ways of writing "no overrides" are therefore equivalent: leaving `configs` out, sending `"configs": null`, and sending `"configs": {}`. The computer toolset (`computer_toolset_20260801`) follows the same rule for its own `configs`.

One of the overrides is `enabled`, an optional boolean or null that decides whether the model is offered the member. When `enabled` resolves to false, the member is withheld from the schema that the model is served. The default for `enabled` is set per member in the browser toolset, so it should not be assumed to be true for all of them.

The navigation and tab members illustrate the pattern. They are `navigate`, `new_tab`, `close_tab`, `list_tabs` and `switch_tab`, and each has its own key. This entry removes two of them and leaves the other three at their defaults:

```json
{
  "type": "browser_toolset_20260801",
  "configs": {
    "new_tab": { "enabled": false },
    "switch_tab": { "enabled": false }
  }
}
```